**`Cache-Control` values of the transparency log, by response type**

`Cache-Control` takes one of two values on the beta Access Transparency transparency log endpoints of the Compliance API:

| Value | Responses |
| --- | --- |
| `private, max-age=604800, immutable` | Full tiles (Merkle hashes) and full entry bundles (leaf bytes) |
| `private, no-store` | Everything else, including partial tiles, checkpoints, proofs, keys and errors |

The first row covers content that never changes once it is full. A tile is not covered by that row while it is still partial, and a partial tile is sent with `private, no-store`.